**Permissions in the Files.com MCP connector**

The Files.com MCP connector, which brings a Files.com site into Claude, relies on the permissions and access controls that the user already has in Files.com. As a result, Claude can only work with the files and folders that the connected account is authorized to use. A folder that the account is not authorized to use is unavailable to Claude through the connector.